The form is nearly complete, but one value is missing. A developer at a plant nursery is connecting a Cloud Run care-tips chatbot to the Claude API and knows the Google service account only by its email address. The setup also asks for a long number that identifies it.

That number is the `sub` claim in a Workload Identity Federation (WIF) federation rule, the rule that decides which Google identity tokens Anthropic accepts. `sub` holds the service account's numeric unique ID, and the gcloud CLI prints it:

```bash
gcloud iam service-accounts describe inference-worker@my-project.iam.gserviceaccount.com --format='value(uniqueId)'
```

Replace the example email with the chatbot's own service account, which must be user-managed and not the Compute Engine default. Put the full output in the rule's `claims.sub`, next to `claims.email`. Google never reuses this ID, so the rule stays protected if the account is deleted and recreated under the same email.